**`request_counts` after canceling a Message Batch**

`request_counts` is the field of a Claude API Message Batch that gives the number of canceled requests, in its `canceled` value. In the example response of the beta Cancel a Message Batch endpoint, that value is 10. The field is a tally only and doesn't identify the requests. Determining which particular requests were canceled requires checking the individual results within the batch.